Whether a blockchain transaction should close a bill or an invoice depends on which way the funds moved. An outflow points to a bill, and an inflow points to an invoice. In the `tres-invoice-bill-matching` skill of the TRES Finance plugin for Claude Code, that direction is read from the sign of one field on the chosen TRES sub-transaction: `balanceFactor`, negative for outflows and positive for inflows.